IBM Plex is the type family of the Claude for Manufacturing artifact style, set out in `shared/artifact-style.md`. IBM Plex Sans Condensed is `--font-display`, IBM Plex Sans is `--font-body`, and IBM Plex Mono is `--font-mono`. The guide loads them from Google Fonts, which it describes as the one host the artifact sandbox allows.

```css
  --font-display: 'IBM Plex Sans Condensed', 'Arial Narrow', sans-serif;
  --font-body: 'IBM Plex Sans', -apple-system, BlinkMacSystemFont, sans-serif;
  --font-mono: 'IBM Plex Mono', 'SF Mono', Consolas, monospace;
```